`ackReaction` makes the Claude Code Discord plugin react to each inbound message on receipt, as a "seen" acknowledgment. An empty string disables it.

```
/discord:access set ackReaction 🔨
/discord:access set ackReaction ""
```

Unicode emoji can be given directly. A custom server emoji has to be written in the full `<:name:id>` form. To get the ID, right-click the emoji and copy its link; the ID is at the end of that URL.